A support agent who must answer a billing problem, turn down a feature request, tell a customer about an outage, or check in after getting no reply can start from a prewritten message for each of those four situations. These fill-in templates are part of `/draft-response`, a skill in the customer-support plugin that Anthropic publishes in its knowledge-work-plugins repository on GitHub.